**How structured outputs and plain JSON schemas fit together**

Structured outputs on Claude Platform work from a JSON schema that the developer places in the request, and Claude's response follows that schema. The schema does not have to start as a type in the developer's programming language. It can be sent as plain JSON, called a raw JSON schema. That form suits three origins: a file, an OpenAPI spec, and code that builds the schema at runtime.